**Code review question: a teammate's PR drops old messages before each Claude API call. What should I check?** *He linked the cookbook recipe he adapted, so I'm inclined to approve it.*

Hold the approval until the edit has been compared with Anthropic's Preserved thinking page. That page governs which changes to conversation history are valid. The client-side prune recipes in the cookbook, and the ones in the cost guide as well, do not account for preserved thinking, so matching one of them does not show that the edit is allowed. Ask him to list exactly what the code removes or rewrites in the history and to confirm each change against the Preserved thinking page. If the recipe and that page point in different directions on validity, follow the page.